**The `ip-eou-investigation` skill in the Patsnap IP Plugin checks whether my product runs into other people's patents, correct?**

No, it works in the opposite direction. In the Patsnap IP Plugin for Claude, `ip-eou-investigation` is for finding third-party products that may use your own patents. The skill finds the relevant patents, explains their key claim features, researches competing products and then maps the evidence into a comparison. Its description says "may use," so the products it looks for are possible matches. For freedom-to-operate research that starts from your own confirmed product and its target countries, the plugin offers a separate skill, `ip-fto-search`.